The on-call engineer for a ski resort's snow-report bot is guessing. The bot's calls to the Claude API are refused with a `401`, and she has been changing one setting at a time to see what helps.

The cause is recorded in the Claude Console. The bot uses Workload Identity Federation to trade a JWT-SVID (a short-lived token from Idira Secure Workload Access, or SWA) for an Anthropic access token. A failed exchange returns `401` `authentication_error`, and the **Authentication events** tab shows the reason. Four reasons tell her where to look:

- `jwt_issuer_mismatch`: the federation issuer's `issuer_url`.
- `jwt_kid_not_in_jwks`: whether the rule's issuer has the SWA issuer URL.
- `match_subject_prefix`: the rule's `subject_prefix`.
- `jwt_lifetime_too_long`: the trust domain's `jwt.token_ttl` or the issuer's maximum lifetime.

Other reasons exist, and errors such as a missing token file happen before any exchange.